**The pre-create gate for TRES Finance rollup rules**

A rollup rule in TRES Finance claims a set of sub-transactions and rolls them up. The TRES Finance plugin for Claude Code splits the work on these rules between two skills. The tres-rollup-rules skill designs and proposes new rollups. The tres-rollup-review skill takes a rule that is already fully specified, computes exactly which sub-transactions it will claim with every filter applied, and flags genuine problems before the rule exists: zero matches, overlap and config mistakes. It never executes mutations.

A separate review is needed because discovery in tres-rollup-rules is coarse. It groups sub-transactions only by wallet, asset and direction, and it never applies one candidate's complete combination of fees, method_ids, subtx_type, amount bounds, counterparty and excludeRollups. The review skill closes that gap rule by rule with the `subTransactionRollupRulePreview` query, which runs the engine's real `query_sub_transactions`. The result is an exact match count, which supports a zero-match gate, along with awareness of overlap before creation.

This gate is called Mode A. When tres-rollup-rules invokes the review skill through the Skill tool, the review instructions load into the same context that already holds the candidate rule objects, so nothing is passed as an argument. The skill tells Claude to take candidates one at a time and give each exactly one verdict:

- **PASS**: clean and ready to propose, with the exact sub-transaction and parent-transaction count.
- **DROP**: matches 0 sub-transactions and must not be created.
- **FIX**: a config problem, stated with the exact change, such as "minAmount > maxAmount".

Overlaps are written up as notes and never lead to DROP or FIX. After one verdict line per candidate, control goes back to tres-rollup-rules at Step 2.5.